Anyone scanning a Model Context Protocol revision's `changelog.mdx` for features being retired has two dedicated places to look, in addition to the older Major, Minor and Other groupings. Features whose deprecation that revision carries appear under one heading, and features deleted in that revision appear under the other. The two headings are named "Deprecated" and "Removed", and they became standing parts of the changelog through SEP-2596, the Final Process SEP on feature lifecycle and deprecation that was created on 2026-04-17.